No separate event handler is needed to read unbuffered tool input from the Claude API, because fine-grained tool streaming travels over the Streaming messages events already used by standard tool use. With the Python SDK, where `stream` comes from `client.messages.stream(...)`, a single-tool-call response can be assembled like this:

```python
input_json = ""
for event in stream:
    if event.type == "input_json":
        input_json += event.partial_json
```

Concatenated, the pieces form the whole tool input, though the server has not validated it as JSON. The event type to match is `"input_json"`, and the attribute carrying the text is `partial_json`.